# Annotated prompt: a documentation-refresh pipeline on Claude Fable 5

This pipeline rewrites outdated help articles with nobody watching. Three prompt blocks shape its behavior.

**Block 1: intent.**

```text
I'm working on refreshing our help articles for the support team. They need pages that match the current product. With that in mind: update the articles in the setup folder.
```

The block names the larger task, its audience and what the output enables. Claude Fable 5 tends to perform better with that context because it can link the request to relevant information instead of inferring the purpose, which matters especially for long-running agents drawing on several workstreams.

**Block 2: autonomy reminder (excerpt).**

```text
You are operating autonomously. The user is not watching in real time and cannot answer questions mid-task, so asking "Want me to…?" or "Shall I…?" will block the work. For reversible actions that follow from the original request, proceed without asking.
```

The full reminder permits follow-up offers after completion but rules out seeking permission for work already discussed. It also has Claude Fable 5 examine its last paragraph before ending the turn: a plan, analysis, question, next-step list or promise of undone work must become tool calls. Only a finished task, or a block on input that only the user can provide, ends the turn.

**Block 3: elicitation for `send_to_user`,** a developer-defined tool that shows text verbatim mid-turn.

```text
Between tool calls, when you have content the user must read verbatim (a partial deliverable, a direct answer to their question), call the send_to_user tool with that content. Use send_to_user only for user-facing content, not for narration or reasoning.
```

Without such wording, Claude Fable 5 rarely calls the tool, even though it is defined.